A warehouse assistant reads product spreadsheets from the developer's disk and calls a home-made function that looks up stock levels. The developer has already created an agent, an environment and a session on Claude Managed Agents (beta), where the agent runs in Anthropic's infrastructure. The spreadsheets and the lookup function still need a place in the new design.

Local files that the agent reads are uploaded through the Files API and mounted on the session as `resources` (`Resources` in the C# and Go SDKs). The stock lookup is a custom tool: its handler still runs in the developer's process, inside the event loop. When an `agent.custom_tool_use` event arrives, the client runs the function and replies with `user.custom_tool_result`.

One step remains once both pieces are wired up. The developer runs a test session, and only afterward points production traffic at the migrated flow.